**Turning a folder you already use into Claude's workspace**

A landscape designer has years of planting plans in one folder and wants Claude to work there regularly, following her naming rules. She can make a Cowork project, which groups folders, instructions and context for Claude's sessions.

1. Open **Projects** in the left navigation and choose the **+** button.
2. Pick a starting point. **Use an existing folder** fits her case. **Start from scratch** creates an empty project with a new folder, and **Import a project** brings an existing claude.ai project into Cowork.
3. Give the project a name and a short description so it is easy to tell apart in the sidebar.
4. Attach the local folders Claude should have access to and write the standing instructions, here her naming rules.

When a new client folder appears later, she can attach it from the project's settings, along with more links or projects from Chat, at any time.